# How to set up and query a large Claude project that uses RAG

On Claude's paid plans (Pro, Max, Ultra, Team, and Enterprise), a large project runs on retrieval augmented generation (RAG): Claude searches the uploaded content for what a question needs. These steps help that search find the right material.

1. **Name files clearly before uploading them.** Descriptive filenames help Claude understand and retrieve the right information more effectively. A name such as `warehouse-onboarding-checklist.pdf` says what the file contains, while `doc3-final.pdf` does not.

2. **Upload all relevant material at the start.** Add every document and file that bears on the work upfront. The more context Claude has access to, the better it can assist.

3. **Keep related documents in one project.** Grouping them lets Claude draw connections between different sources. An onboarding checklist, a training schedule, and an equipment guide for the same warehouse belong together.

4. **Name the document when you know which one matters.** Referring to a specific file by name helps Claude focus its search. For example: "Using warehouse-onboarding-checklist.pdf, list what a new hire does on the first day."

5. **Keep maintaining the project as usual.** RAG mode still lets you upload documents, images, and other files, ask questions about the project knowledge, point to particular documents or information, and add or remove content at any time.

Day-to-day work feels similar to a regular project. The main difference you will notice is Claude using a project knowledge search tool whenever it needs to find relevant information in your uploads.